A game studio's build engineer installed a mod, a plugin that runs code inside Claude Code, to approve routine commands automatically. One command Claude tries still gets refused, and he can't see why his approval doesn't stick.

A `deny` permission rule matches that command. For tool calls Claude makes, deny rules take precedence over a user's mod wherever Claude Code's built-in guard, `sec-default@builtin`, loads. The guard loads on machines with managed settings or a `managed-mcp.json` file, and in sessions that run on `/login` credentials for a Team or Enterprise plan. The studio's laptops have managed settings, so the refusal holds.

If the studio wants users' mods to approve some calls that a `deny` rule refuses, its administrator can set `allowModsToOverrideDenyRules`. Without it, the default stands: a call that a deny rule refuses stays refused.